One span per request is what the Anthropic C# SDK contributes to OpenTelemetry tracing. The behavior has a condition: the SDK emits those spans when the .NET application has added the SDK's sources to its own OpenTelemetry tracer provider. If Claude API calls are missing from your traces, check that the provider setup includes this call:

```csharp
AddSource("com.anthropic.sdk.csharp*")
```